**PreCompact hooks that block compaction in Claude Code**

PreCompact hook support for blocking compaction was added in Claude Code 2.1.105, released April 13, 2026. A hook had two ways to stop a conversation from being compacted. It could exit with code 2, or it could return this JSON:

```json
{"decision":"block"}
```

Either signal was enough to block the compaction.